`iss` and `sub`, taken together, identify the agent behind a Claude Managed Agents workload authorization grant (beta, by request), and `nickname`, a label such as "Ticket triage", must not be used for authorization. An authorization server applies the customer's policy to that agent and can narrow access by `workspace` or `agent_id`. Checking the issuer and nothing else leaves access open to every agent in the customer's organization.